**Getting the public key for a `k=ecdsap384` record**

Proving domain control to the official MCP (Model Context Protocol) Registry, in preview, with a `v=MCPv1; k=ecdsap384` TXT record calls for a `p=` value holding a base64 compressed public key. The first command below creates `key.pem`, and the pipeline after it prints that value:

```bash
openssl genpkey -algorithm EC -pkeyopt ec_paramgen_curve:secp384r1 -out key.pem
openssl ec -in key.pem -text -noout -conv_form compressed | grep -A4 "pub:" | tail -n +2 | tr -d ' :\n' | xxd -r -p | base64
```

These steps make up the ECDSA P-384 option of DNS authentication, which also runs on macOS's default LibreSSL.